A payout that reaches the books through a bank feed already exists as a ledger line, and what remains to be settled is whether it has been matched. For that reason, unreconciled bank lines naming a payment processor are to be listed as action items, grouped by processor, ahead of any CSV matching. Claude gets this bank-feed-first instruction in Step 3 of month-end-prep, the skill in Anthropic's small-business plugin that pulls the closing month's settlement reports from any connected PayPal, Square, Stripe or Shopify account.